# Decision guide: running the single-agent-loop skill on your system

The single-agent-loop skill, part of Anthropic's single agent loop kit, runs in Claude Code and works through moving a system of subagents toward one agent loop. The cases below cover what it does in different situations.

**If you wonder whether your framework fits:** the skill is not tied to one. It reads whatever orchestration code is in the repo, and it keeps its notes in `single-loop/` in that repo.

**If you have no eval, or yours does not test the whole system:** you can still start. Be ready to supply some real requests and a safe way to run your system on a test request. The skill drafts about ten tasks and runs them only after you have corrected what done means for each.

**If you disagree with the audit:** correct it. The skill begins by auditing, then stops and shows one of four verdicts per subagent:

- *Fold* turns the subagent into a skill and tools in the main agent.
- *Merge* combines subagents that always run together.
- *Call as a tool* keeps the subagent and has it return a structured result.
- *Keep* retains the subagent.

**If you are deciding whether a change stays:** read its comparison. The plan proceeds one change at a time, each with its own eval run, and the decision is yours.

**If the replacement does not hold up:** the subagent is not removed. The kit makes no assumption that a single loop always wins. It scores each change on the same eval before and after, and removal depends on the numbers showing that the replacement holds.